Which version of projects a member uses matters for upload screening on claude.ai. An attachment in a project normally goes to the organization's AI security server for a verdict, but in the new version of projects it isn't checked, or isn't always. Chat attachments are screened, the unified Claude experience included, and this extends to the mobile apps and Claude Desktop. Plain text or code files read by the app itself are left out. These are coverage rules of file checks, an Inference hooks beta for Claude Enterprise.